**Rewording a tool while a Claude API conversation is under way**

Suppose a tool's description needs new text after several turns. Leave the original entry in `tools[]` alone and append a system-role message that supplies the replacement under the same tool name. Claude uses the replacement from that point in the conversation forward, on supporting models such as Claude Opus 5.6 (Claude Sonnet 5 is excluded). In Python:

```python
messages.append({"role": "system", "content": [
    {"type": "tool_addition", "tool": {
        "type": "tool_definition",
        "definition": {
            "name": "get_forecast",
            "description": "Get 5-day forecast. Call this for future dates.",
            "input_schema": {"type": "object",
                             "properties": {"city": {"type": "string"}}},
        },
    }},
]})
```

The mechanism is a `tool_addition` block whose `tool` has type `tool_definition`, and it is enabled by the beta header `inline-tools-2026-09-15`.